To learn whether edited chats get rejected, the developer of a screenplay-feedback tool on Claude Fable 5.1 changed the last message of an old transcript from another model, sent it, and got an empty array. That test showed nothing about the preserved-thinking check, which matches each `thinking` block against the conversation that preceded it.

A valid probe of enforcement has these parts:

- The history comes from the target model itself, here Claude Fable 5.1.
- A thinking block sits after the edit.
- The request carries the `thinking-binding-controls-2026-08-01` beta header and no `prefix_mismatch_behavior` field.

The same request is also sent with the unedited history. A 400 counts as the check's error only when the unedited version doesn't get it. `thinking_mismatch_allowed` entries, which mark blocks that failed without an error, mean the request got none. An empty array proves nothing.